Staff at a credit union paste an identifier into an internal chatbot to look up a collection of Claude add-ons. Some paste the collection's name, and others drop a character. The bot answers "lookup failed" every time, and its developer wants more useful replies.

The Plugins API for Claude Enterprise organizations separates these cases by status code when it receives a `marketplace_id`, the ID of a plugin marketplace. A value without the `marketplace_` prefix, such as `engineering-tools`, gets `400`, so the bot can explain that this is not a marketplace ID. A value that carries the prefix but does not resolve gets `404`. A prefixed ID owned by another organization also gets `404`, so the reply should say "not found in this organization" and avoid claiming that the marketplace does not exist. `GET /v1/organizations/plugin_marketplaces` (scope `read:plugins`) lists valid IDs for the bot to suggest.